The `AI_FLOW_*` variables of Claude Code for GitLab CI/CD (currently in beta) are `AI_FLOW_INPUT`, `AI_FLOW_CONTEXT` and `AI_FLOW_EVENT`. They are used when the job is invoked via web or API triggers with context payloads. The quick-setup job in `.gitlab-ci.yml` prints all three before it runs Claude Code:

```yaml
    - echo "$AI_FLOW_INPUT for $AI_FLOW_CONTEXT on $AI_FLOW_EVENT"
```